An organization that wants its Claude data encrypted with a key it provisioned itself, rather than with Anthropic's default encryption, is looking for a customer-managed encryption key. The organization supplies the key, and Anthropic applies it to certain data in Claude. The usual abbreviation for the feature is CMEK. Access is limited to eligible organizations on Enterprise plans or the Claude Platform, and enabling it disables or changes some things in Claude.